An engineer builds a side panel for support agents that should show details of the customer interaction in progress, but the panel comes up with nothing about it. In Zoom Contact Center terms, the engagement context is missing. The "Common Drift and Breaks" guide in the Contact Center skill of the Zoom plugin, a partner-built Claude plugin in anthropics/knowledge-work-plugins, names three likely causes. First, the app may not be running in Contact Center context at all. Second, the SDK capabilities it needs may be missing from `config`. Third, the identity/context token path may be incomplete. The guide presents these as likely causes rather than certainties, so the engineer treats each as a hypothesis: where the app is running, what `config` declares, and whether the token path is complete.